**Q: I thought the MCP Inspector could only launch local servers from a command like `node build/index.js`. Mine is hosted at a URL and expects a tenant header. Am I out of luck?**

No, the MCP Inspector also connects to HTTP and SSE servers. Pass the address with `--server-url` and pick the transport with `--transport`, which accepts `http` (meaning Streamable HTTP) and `sse`. If the server needs a request header, add it with `--header`.

```bash
mcp-inspector --server-url https://api.example.com/mcp --transport http \
  --header "X-Tenant: acme"
```

That command connects to `https://api.example.com/mcp` over Streamable HTTP and supplies the header `X-Tenant: acme`. For an SSE server, use `--transport sse` with that server's URL.